The Data Processing Addendum is the Anthropic document that gives the details on how Anthropic may process data from a Claude Team or Enterprise organization. Anthropic may process that data for internal processes such as safety-related review, product support or incident response. An executive director, board or legal counsel checking who can see the organization's conversations can review the addendum directly.